Sending a Slack message from a Claude Managed Agents (beta) session with a vaulted secret works only if that secret travels somewhere substitution reaches. Anthropic fills in vaulted environment-variable values in a request's headers and body, never in its URL path, and an incoming webhook keeps its secret in the path. The header-based route avoids the problem: store a bot token in the vault (Anthropic's managed credential store), send it in `Authorization`, and post through `chat.postMessage`.